**After a batch of agents finishes, can I tell from Claude Code's agent view which ones opened a pull request?**

Yes. Anthropic describes this as seeing what shipped, one of the patterns it noticed among early users of agent view in Claude Code. Two things help: every row in the list has status indicators, and peek, the preview you get by selecting a session, shows a title. Together they make it easy to scan the list and spot which sessions produced a PR, without attaching to each session to read its full transcript.